A connection to mcp.workiom.com and a way to generate Workiom vibe apps come bundled together in one Claude marketplace listing. The connection is provided by a component called Workiom, while the generation of vibe apps, which are self-contained static web apps for a Workiom tenant, is handled by a component called workiom-vibe-apps. Together these two pieces form what is included in the Workiom plugin.